Members of Claude Enterprise organizations, and people using the Claude mobile apps, are examples of users who add a connector without ever being offered sign-up with their Claude account. A developer estimating how many accounts a connector will bring in should allow for that gap. The prompt these people never see is the **Continue with Claude** dialog box in the Sign in with Claude beta.